**Q: Can I read what's drawn on a Confluence whiteboard through the API, the way I pull a page body with `body-format`?**

No. The Confluence API reference in the confluence plugin of Anthropic's claude-tag-plugins repository states that whiteboard content isn't readable via REST, so the whiteboard endpoint has no `body-format` parameter.

You can still manage the whiteboard as an object in Confluence Cloud. Create one with `POST /api/v2/whiteboards`, sending a body with `spaceId`, `title` and `parentId`. Fetch or delete it with `GET` or `DELETE` on `/api/v2/whiteboards/{id}`. Its place in the content tree and its permissions are available through four sub-resources:

```
GET /api/v2/whiteboards/{id}/direct-children
GET /api/v2/whiteboards/{id}/descendants
GET /api/v2/whiteboards/{id}/ancestors
GET /api/v2/whiteboards/{id}/operations
```

The first three cover the tree, and `/operations` covers permissions.